**"command not found" as a bash tool result**

"command not found" is the shell message an application passes along when Claude, using the Claude API bash tool (`bash_20250124`), requests a command that doesn't exist. The message becomes the `content` of a `tool_result` block inside a `user` message. The block also carries the `tool_use_id` of the request and `"is_error": true`, which marks the call as failed.

```json
{
  "role": "user",
  "content": [
    {
      "type": "tool_result",
      "tool_use_id": "toolu_01A09q90qw90lq917835lq9",
      "content": "bash: nonexistentcommand: command not found",
      "is_error": true
    }
  ]
}
```